**Which lines may be quoted as examples**

To make the results more vivid, the owner of a fitness-coaching chat app on the Claude API asks for a few snippets of real replies on the page. An eval hillclimb, the round-by-round tuning of an app against an eval set, puts tight limits on this. A custom results page built in addition to `report.html` quotes transcript lines only where a round's `change.md` already quotes them. For the test split, the held-out cases, it never quotes or embeds a transcript, an artifact or a judge explanation. It links to the file, and the session that proposes changes does not open that file. The owner gets the snippets already present in `change.md`, plus links for the rest.